**Q: Docs, Slides, and Design templates in Claude: which plans, and do I have to enable them?**

All plans have them: Free, Pro, Max, Ultra, Team, and Enterprise. These three templates are starting points for Claude artifacts, the work Claude opens beside your chat, and they are on by default.

Enterprise is the exception to the default. There, Docs, Slides, and Design turn on by default on October 15, 2026. An Enterprise owner who wants them sooner can turn them on ahead of that date.

Artifacts also need Cloud code execution and file creation (Create and edit files in the updated Settings layout) switched on, under Settings > Capabilities on Free, Pro, Max, and Ultra, or Organization settings > Capabilities on Team and Enterprise.